**If Code Modernization finds a hardcoded key in the old code, where does it end up?**

The Code Modernization plugin for Claude Code keeps secrets out of the artifacts you share. A discovered credential is masked, for example as `AKIA****`, and inventoried in a gitignored file named `SECRETS.local.md`. Outside git, the inventory goes to `~/.modernize/<name>/`, where `<name>` is the label you chose for the system. The `harden` command places the hunks that remove credentials in a separate patch, which is also gitignored. If you pass `--show-secrets`, the raw values are written to the quarantine file only.